Claude Cowork can handle an ad-hoc data question, meaning a one-off request from the business such as why a margin fell, from start to finish. It writes the SQL, runs that query against the data warehouse, and explains in plain English what is driving the number. It also produces a chart spec, a description of a chart that can be added to a dashboard. The analyst ends up with the query, the chart and the written answer from a single request.